**Letting Claude use a company's knowledge base**

When a company wants Claude to draw on its internal documentation or knowledge bases in Claude Desktop, it can follow an approach that enterprises are already taking. They package a Model Context Protocol (MCP) server that runs locally on each user's machine and provides access to that internal material. The installable package they build is a desktop extension.